Claude Security, the capability in Claude that watches codebases for vulnerabilities and suggests patches, is available in beta on Enterprise plans. It has three prerequisites. The organization needs an active Claude Enterprise plan. Every person who will use Claude Security needs a seat that includes Claude Code. If the Enterprise plan is seat-based, usage credits must also be turned on.